**Can I script the management of my Anthropic organization, or is that only possible by hand? We automate everything else and I'd like this to fit in too.**

You can script it with the Admin API. Anthropic released it for the Claude Platform on November 21, 2024, and it allows users to manage their organization's resources programmatically. Its purpose differs from that of the Messages API: the Messages API is where your application sends messages to Claude, while the Admin API is for administering the organization itself from code. If your goal is to bring organization management into your existing automation, the Admin API is the part of the platform to build on.